Skepticism came first for the developer of a hotel front-desk assistant. She had learned that touching the tool list wipes the cache, so she assumed that letting Claude pick up a late-checkout or shuttle-booking function mid-chat would do the same.

With the Claude API's tool search tool, it doesn't, and the reason is where the new definition goes. Tools deferred with `defer_loading` are left out of the system-prompt prefix. When Claude discovers one through tool search, its definition is appended inline to the conversation history as a `tool_reference` block. The prefix never changes, so prompt caching is preserved.

Editing the `tools` definitions is a different matter: that invalidates the tools, system and messages caches. Her setup is therefore a small always-loaded set, cached with `"cache_control": { "type": "ephemeral" }`, while the rarer front-desk functions are deferred and found when needed, with the same cache hit on every turn.